Olena is prototyping an interview-practice bot in Python and wants the simplest way to stop long chats from exceeding model limits. She wonders where the size check should go.

The Claude Cookbook's "Session memory compaction" recipe (Claude API, `claude-sonnet-4-6`) shows a baseline class, `TraditionalCompactingChatSession`, whose `context_limit` defaults to 10000 tokens. Compaction means replacing the history with a summary. The check opens `chat()`, shown here without its print statements:

```python
def chat(self, user_message: str) -> tuple[str, anthropic.types.Usage]:
    if self.current_context_window_tokens >= self.context_limit:
        self.compact()
    self.messages.append({"role": "user", "content": user_message})
```

`current_context_window_tokens` holds the approximate conversation size, and `compact()` requests the summary. Because the call comes before the append, it compacts everything prior to the new user message. The recipe labels checking at the moment the user sends a message "NOT IDEAL!": Olena's candidate would sit waiting while the summary is generated.